**Claude Java SDK tool runner: what name does my tool get? I assumed it keeps the class name, `CalculateSum`.**

It doesn't keep that spelling. The Anthropic Java SDK takes the name of the tool's input class and converts it to snake case, meaning lowercase words joined by underscores. A tool built from `CalculateSum` is therefore named `calculate_sum`.

```java
BetaRunnableTool tool = BetaRunnableTool.of(
    CalculateSum.class,
    input -> BetaToolResultBlockParam.Content.ofString(
        String.valueOf(input.a + input.b)));
```

Notice that this call has no name argument. In the generated definition, the entry reads `"name": "calculate_sum"`. The tool runner, a beta helper that executes tools when Claude requests them, gets the name from the class in the same way that it gets the JSON schema and input parsing.